handing-over-documents is the skill in the Dazzer plugin for Claude that describes how a whole document reaches the Dazzer memory and how it is read back. That memory is one a person and their team's AI tools read from and save to. The skill covers handing over writing that was read together with its description, sending a file or folder over the web, and reading a document back quoted.